# One-shot and multi-shot prompting with Claude

An instruction can describe the answer you want from Claude, or the prompt can contain a sample of that answer. Including samples is called one-shot prompting when the prompt holds a single example and multi-shot prompting when it holds several. Each example is an input/output pair: a sample input together with the response that would be ideal for it. This is among the most effective prompt engineering techniques.

The technique works by demonstration. Some requirements have nuances that are difficult to put into words, and a worked pair shows them directly. Prompts built this way are more reliable, and Claude gets a better grasp of complex requirements.

Consider a prompt that asks Claude to label a tweet "Positive" or "Negative". One tweet reads: "Yeah, sure, that was the best movie I've seen since 'Plan 9 from Outer Space'". Its wording sounds like praise, yet the film is famously terrible, so the tweet is sarcastic and the correct label is "Negative". Examples added to the prompt show Claude how to respond correctly to input like this.

A well-formed example has three parts:

1. An introduction that announces it, such as "Here is an example input with an ideal response".
2. XML tags that give it structure, such as `<sample_input>` and `<ideal_output>`.
3. Concrete content that demonstrates the behavior you want.

Put together, a simple example for the tweet task looks like this:

```
Here is an example input with an ideal response:
<sample_input>
Great game tonight!
</sample_input>
<ideal_output>
Positive
</ideal_output>
```

A second pair that maps a sarcastic tweet to "Negative" turns this into a multi-shot prompt and covers the harder case.